An amateur-observatory booking site has a night-planning assistant that was recently revised. To reproduce a member's bug report, the developer wants last week's revision, version 3, with a single change to its instructions. His first attempt picked up the newest revision instead.

Claude Managed Agents accepts three forms for a session's `agent` parameter: a string ID, a `{"type": "agent"}` object and a `{"type": "agent_with_overrides"}` object, which swaps selected settings for one session. All three share one default: with no `version`, the session uses the agent's latest version. That explains the first attempt. The override form also accepts `version`, and then applies its changes on top of that specific version (Python SDK):

```python
session = client.beta.sessions.create(
    agent={
        "type": "agent_with_overrides",
        "id": agent.id,
        "version": 3,
        "system": revised_prompt,
    },
    environment_id=environment_id,
)
```

Fields that he omits are inherited from version 3.